Anyone tracing when `claude-sonnet-5-5` entered ClaudeForFoundationModels, the project at anthropics/ClaudeForFoundationModels, will find the date 2026-09-28. The model was introduced that day in version 0.2.2. It should not be confused with Sonnet 5.6, a different model that the project added later, in version 0.2.4 on 2026-12-21, together with Opus 5.6 and Fable 5.2.